`ANTHROPIC_API_KEY` is required for chat in the telecom example (ACME Mobile) of Anthropic's anthropics/commerce-agents repository. The key can sit in the `.env` file at the root of the repository or be set in the environment. Two parts of the demo work without it: browsing the carrier catalog and using the widgets in the merchant portal.